**Custom tools or changed memory sync in a per-session sandbox**

Serving custom tools from a self-hosted Claude Managed Agents (beta) sandbox calls for an SDK worker inside it, and so does using memory sync settings other than the defaults. If either need applies, change the image's entrypoint from the CLI's `ant beta:worker run` to a program written with the SDK. That program builds a worker object and calls the method that runs the session. The class is `EnvironmentWorker`, and the method is `handle_item()` in Python, spelled `handleItem()` in TypeScript and `HandleItem()` in Go.